Joining tables is the chore at a sports league scheduling company: one internal table stores organizations by a prefixed ID, another by UUID, and records of Anthropic staff views must link to both. Access Transparency events supply each format. An `anthropic_access` activity on the Compliance API Activity Feed names the organization that owns the content as `organization_id` (tagged, `org_...`) and as `organization_uuid` (UUID). The workspace appears as `workspace_id`, a string or null, and as `workspace_uuid`, a UUID that is present when the access was scoped to a workspace. One caution applies if the developer also checks events against the transparency log (beta), the organization's append-only signed record. `workspace_uuid` isn't among the log's leaf fields, so an inclusion proof doesn't cover it, and it shouldn't be labeled as verified by that proof.